**`DATABASE_URL` in a DBHub setup for the Claude Agent SDK**

`DATABASE_URL` is the environment variable that holds the Postgres connection string when a Claude Agent SDK script uses the DBHub MCP server. The config file `dbhub.toml` contains only `dsn = "${DATABASE_URL}"`, and DBHub fills in the value from the process environment at the moment it loads the config. The connection string therefore never appears in the file. Set the variable before running the script, swapping the placeholders for your own database details:

```bash
export DATABASE_URL=postgresql://user:password@localhost:5432/mydb
```